Before switching an agent to Claude Opus 5.6, inspect what its loop sends back after tool calls. The model mixes server tool calls with client tool calls in one response more frequently than Claude Opus 5.5 does, so a code path that was seldom reached can become more common. If the reply to such a mixed response includes extra content of any other type, the Messages API rejects the request with a 400 error. The only block type allowed in that reply is `tool_result`.